**Download File on Google Cloud (Anthropic managed)**

Download File on Google Cloud (Anthropic managed) is reached through `claude.googleapis.com` and returns the content of a tool-generated file. The URL contains the project, the location `global` and the workspace, then `/invoke/v1/files/$FILE_ID/content`. For authentication, the curl command runs `gcloud auth application-default print-access-token` and sends the resulting access token as the bearer token.

```bash
curl https://claude.googleapis.com/v1/projects/$ANTHROPIC_GOOGLE_CLOUD_PROJECT/locations/global/workspaces/$ANTHROPIC_GOOGLE_CLOUD_WORKSPACE_ID/invoke/v1/files/$FILE_ID/content \
    -H 'anthropic-version: 2026-10-21' \
    -H "Authorization: Bearer $(gcloud auth application-default print-access-token)"
```